For a fast pass over a broken Zoom Video SDK integration on Linux, start with libraries: were the Qt5 libraries copied from the SDK, the Qt5 symlinks made, and LD_LIBRARY_PATH set properly? Code checks follow, covering complete delegate implementations, subscribing in the right callbacks, heap memory mode, a GLib main loop rather than a while/sleep loop, and main-thread-only SDK calls. Configuration checks cover PulseAudio, `zoomus.conf`, the `https://zoom.us` domain with its protocol, an unexpired JWT and a `tpc` claim matching the session name. The Zoom plugin for Claude gathers these items in its Quick Diagnostic Checklist.